**My validator rejects files over 5 MB on disk before sending them to Claude on Bedrock. Good enough?**

It measures the wrong thing. For Messages API image requests, the 5 MB per-image cap is counted on the base64-encoded data, so encode the image first and run your check on the encoded result. The cap is the same on Amazon Bedrock and on Amazon Bedrock (bedrock-runtime).

Your validator should cover two further rules that hold on both platforms. Base64 is the only accepted image source, which rules out URL and Files API `file_id` references. The total request size is also lower there, so a request with several images needs attention as a whole even when each image passes the 5 MB check.